# The `oauth` field in a plugin's `.mcp.json` entry

The `oauth` field is unnecessary in a plugin's `.mcp.json` server entry for Claude Desktop on 3P, even when the remote MCP server requires users to sign in. Entries in this file follow Claude Code's format. One value breaks the entry, because Claude Code skips any server whose entry contains it:

```json
"oauth": true
```